Yusuf was given the address of his company's catalog of Claude Code add-ons. In a session he types `/plugin add <source>` with that address. A panel opens on a tab called **Discover**, no error appears, and he can't tell whether the catalog was registered.

In Claude Code, `/plugin add <source>` isn't the command for this job. Typing it just opens the `/plugin` panel on the **Discover** tab, so the absence of an error message doesn't signal success. The catalog that Yusuf wants is a marketplace, which is where Claude Code installs plugins from, and the word `marketplace` has to be part of the command:

```text
/plugin marketplace add <source>
```

When the add works, `/plugin marketplace list` shows the marketplace. He can then install from it with `/plugin install <plugin>@<marketplace>`.